"Do we need to file a request to get the higher limits?" asked the founder of a meeting-notes startup in the summer of 2025. The product used Claude Sonnet 4 for routine summaries and Claude Opus 4 for long strategy sessions, and the account had usage tier 2 rate limits.

No request was needed. Anthropic increased Claude API rate limits for the two models a week apart: for Claude Sonnet 4 on July 17, 2025, and for Claude Opus 4 on July 24, 2025. For customers with usage tier 1–4 rate limits, each change applied to the account immediately, with no action required.

The startup's tier fell within that range, so its summaries on Claude Sonnet 4 gained capacity on July 17 and its Claude Opus 4 traffic gained capacity on July 24. Both increases were announced for the Claude API.